**What's `data_refreshed_at` for?**

It appears in cost and usage responses from the Claude Enterprise Analytics API and marks a point after which the data is incomplete. It doesn't certify what came before: earlier data might be incomplete too.

The timestamp matters most when you omit `ending_at`, the end of the date range. The default is whichever comes first, the current time or 31 days after `starting_at`. If `starting_at` was ten days ago, the range ends now, and that can be later than `data_refreshed_at`. The tail of such a report is partial, so compare your range with the timestamp before you present recent totals.

These cost and usage endpoints are legacy and remain supported; the Usage and Cost Analytics API is the choice for new integrations.